One hundred requests per minute is the budget for an organization calling the Admin API, and its endpoints share that figure rather than each getting a separate allowance. A Claude Enterprise sync job that mixes member, group and role calls should plan around the combined total. Creating invites is the exception, with 1,200 requests per hour instead. Exceeding a limit produces the status 429 Too Many Requests.